Overnight, Rafael's monitoring job began failing when it asked the Claude API for a skill's revision history. The log said only "400", because his code recorded the status and threw the response body away.

The List Skill Versions endpoint (`GET /v1/skills/{skill_id}/versions`) has two specific error codes that share HTTP status 400: `claude_code_key_creator_not_member` and `organization_on_hold`. The status alone cannot separate them. The code itself is the value of `error.details.error_code` in the response body, so Rafael changes his handler to parse the body and log that field.

These two codes are not the only possible failures. Like any Claude API method, this endpoint can also return the general HTTP errors. Rafael therefore writes one branch for each named code and keeps a fallback branch that records the status and the full body for everything else.